`max_tokens` needs extra headroom in Claude Sonnet 5.6 requests that use structured outputs or strict tool use. Such a response can consume more output tokens than it returns. Set the limit to about twice the output you expect, and include thinking in that estimate. The parameter is named `maxTokens` in the Java and PHP SDKs and `MaxTokens` in C# and Go.